An identifier that begins with `sesn_` refers to a session in Claude Managed Agents, while one that begins with `agent_` refers to an agent. The prefixes help a developer tell the two apart in this beta product. In Python, `client.beta.sessions.events.stream(session_id)` takes the `sesn_` value, and the `agent_` value is the one printed by `print(agent.id)` after creating an agent.